Omar, an HR generalist at a logistics company, dislikes memorizing commands. He would prefer to describe his problem in plain language and have the right expertise apply on its own. Anthropic's HR Plugin, a people operations plugin for Cowork that also works in Claude Code, supports this through skills, which are domain knowledge that Claude uses automatically when relevant. The plugin includes six:

- `recruiting-pipeline`
- `employee-handbook`
- `compensation-benchmarking`
- `org-planning`
- `people-analytics`
- `interview-prep`

Omar does not need to invoke these the way he would a slash command such as `/draft-offer`. A natural question like "What's our parental leave policy?" is enough to trigger `employee-handbook`, for example. The other five cover recruiting stages, pay against market data, headcount and org design, workforce data, and structured interview plans. Every skill works without any integrations.